**Q: I have a long PDF and no time to read it all. Is that something Claude can help with?**

Yes. You can upload the PDF and have Claude summarize it, which makes a long document easier to digest without reading everything. This use is described in a reference answer, an expected response used for grading, in the evaluation set of the Claude Cookbook "Retrieval augmented generation" guide published in July 2024. In that guide's recorded run, Claude 3.5 Sonnet acted as judge and identified the essential functionality as uploading PDFs and getting summaries in order to understand long documents more easily.